**Whose credentials push the commits on a self-hosted runner**

The runner's own git credentials are the ones behind a push when PR Steward works in a self-hosted environment and the runner doesn't have Anthropic-managed git. That covers the commits PR Steward adds to a pull request while handling review feedback, failing checks, or merge conflicts. So if you want to know what PR Steward authenticates with on one of your runners, the thing to check is whether that runner uses Anthropic-managed git.